**An unexpected prompt for an ordinary-looking path in Claude Code auto mode**

A permission prompt can appear in `auto` mode for a write whose requested path is not on the protected list. This happens when that path resolves to a protected location, such as something inside `.git`. In modes where a classifier model would normally decide on protected-path writes, including `plan` when the classifier reviews commands during planning, this case goes to the user. The mechanism that identifies the real target is Claude Code's symlink check.